A privileged profile should not remain the active one once an administrative login to the Claude API is done, yet the `ant` CLI activates any profile named at login. The cleanup depends on what `ant profile list` showed before the login. If another profile had the `*` mark, pass it to `ant profile activate <profile>`. If nothing was marked, or the privileged profile was, activate a different one from the list. With no other profile at all, delete every profile and credential using `env -u ANTHROPIC_BASE_URL ant auth logout --all`.